**`$ref` as an SSRF risk in MCP tool schemas**

`$ref` is the JSON Schema keyword for referring to another schema, and JSON Schema 2020-12 lets it point at an absolute URI as well as at a location in the same document. SEP-2106, the Final Model Context Protocol (MCP) proposal created 2026-01-06, warns that an implementation resolving every `$ref` with an HTTP request hands attackers a server-side request forgery (SSRF) and fetch amplification primitive. A malicious tool definition can make the host fetch arbitrary URLs, including internal metadata endpoints or large payloads designed to exhaust resources.